Outflows and inflows are kept distinct in a data pack's cash reporting: cash uses and cash sources each carry a clear label. The same sheet displays how net income reconciles to operating cash flow, and wherever possible its figures link to the income statement and balance sheet tabs of the Excel workbook. Claude follows these instructions when building the Cash Flow Statement tab under datapack-builder, a skill in the anthropics/financial-services repository's Investment Banking plugin.